A machine learning engineer reviewing a colleague's proposal wonders which models sat behind the reported cost figures, since a larger model doing all the reading would change the comparison. In the knowledge-wiki quickstart from Anthropic's claude-quickstarts repository, which builds a sourced wiki from a set of documents on Claude Managed Agents, the recorded run kept the default models. Claude Haiku 5.5 powered the agents that read. Claude Sonnet 5.5 had two jobs: it was the lead agent, and it was the raw-documents baseline, the analyst that searches the filings directly with no wiki. The roughly $16 list-price cost of that run on the `core` tier therefore reflects this split between Haiku 5.5 and Sonnet 5.5, and choosing other models would make a run come out differently.